Worried that last night's conversation would vanish by morning, a developer of a crossword app wrote a script that copies each transcript the moment her overnight clue-writing agent finishes.

The rush is unnecessary with scheduled deployments in Claude Managed Agents (beta). Each run starts a session, and sessions are stateful resources: their transcripts persist until you delete them. She can read a transcript later, and removing it is a step she has to take herself.

Scheduled deployments are also not eligible for zero data retention (ZDR). There is one exception, which is self-hosted Managed Agents under Legacy ZDR. Her agent runs in a cloud environment, so the exception does not apply to it, and each night adds another stored transcript until she deletes it.